Halfway through a long chat, an application may want a different model or an additional beta header value. Inside a message thread (beta), where the Claude Messages API keeps the conversation server-side, a continue request cannot make that switch: these settings are fixed, and altering any fixed field yields a 400 `thread_fingerprint_mismatch`. The old thread is left behind instead. All messages so far go out again along with the changed setting, in a request carrying `"thread": {"type": "create"}`, which starts a new thread.